Requests from a bicycle-repair diagnostic app do name a customer to charge, and the Claude API still answers 403 `linked_billing_required`. The developer's organization is limited by Anthropic to billing customers under Claude Platform OAuth linked billing (beta), so attention turns to the user profile, the record that a customer's Claude organization is linked to.

Start with who is behind the profile. If it's linked to the same organization that owns the app, that link works only while the app's status is **Testing**. Past that stage, bill a repair shop's profile instead.

If the profile does belong to a real shop, look at its `access_type`. When the value isn't `passthrough`, update the profile with:

```json
"access_type": "passthrough"
```

The change can take about 10 minutes to take effect. A test request sent right after the update may be refused again without anything else being wrong.